An image can reach the Claude API from C# in three ways: as encoded bytes inside the request, as a web address, or as an id from the Files API. The Anthropic C# SDK has a class for each. Inline base64 data goes in a `Base64ImageSource`, a web address in a `UrlImageSource`, and a Files API id in a `FileImageSource`. Whichever one fits is assigned to the `Source` of an `ImageBlockParam`.